# Session saving warnings in Claude Code

Claude Code writes a transcript of each session to disk as you work. When it isn't saving that transcript, it says so on a persistent line below the input box. The session continues to work normally; the warning tells you that the session may be missing from `--resume` later. Three warnings belong to this group, and they differ in cause.

The first reports a storage fault:

```text
Transcript writes are failing (disk full — ENOSPC) · recent messages may not be saved for resume
```

The error code in parentheses identifies the remedy. `ENOSPC` calls for freeing disk space, `EDQUOT` for raising or clearing the disk quota, and `EACCES`, `EPERM`, or `EROFS` for restoring write access to the transcript location.

The second reports an opt-out. It begins `Transcript saving is off — CLAUDE_CODE_SKIP_PROMPT_HISTORY is set`. That environment variable exists for ephemeral scripted sessions. A session that starts with it set gets neither a transcript nor prompt history, so `--resume`, `--continue`, and up-arrow history won't show it. If you set the variable on purpose, the notice needs no action.

The third reports an inherited state. It begins `Transcript saving is off — inherited CLAUDE_CODE_CHILD_SESSION marker`, and it can appear when you start an interactive session inside another session that has saving turned off, such as a `claude -p --no-session-persistence` run. Enter `/export` to keep a copy of the conversation you're in. To have the next session saved, exit and launch from your shell with persistence forced on:

```bash
CLAUDE_CODE_FORCE_SESSION_PERSISTENCE=1 claude
```